SDK tracing and API tracing are independent OpenTelemetry options on Claude Platform, so either one can be set up without the other. SDK tracing produces spans from the Anthropic SDK, and API tracing produces spans from the Claude API, where a span means one step in a trace. With both in place, a request's SDK spans and API spans share one trace, and anything that either option would capture alone is captured.